**Recovery note: rebuilding a Claude Enterprise group that was deleted by mistake**

*Situation.* An administrator deleted the Engineering group through the Claude Enterprise (claude.ai) Admin API, intending to delete a different one. The team kept its own list of member user IDs.

*What the deletion did.* All engineers are still members of their organizations. They no longer hold the permissions that came from the roles attached to the group. The group had a spend limit, and that limit has stopped applying to them, so the person who owns the budget should be told along with the team.

*Recreating the group and its membership.* With an Enterprise Admin API key that carries `write:rbac_groups`, which both calls need, the Python SDK code is:

```python
client = anthropic.Anthropic()

group = client.beta.organization.rbac_groups.create(name="Engineering")

saved_user_ids = ["user_01AbCdEfGhIjKlMnOpQrSt"]
for user_id in saved_user_ids:
    client.beta.organization.rbac_groups.members.add(group.id, user_id=user_id)
```

An ID on the saved list may belong to someone who has since left. The add returns 404 for any user who is not in one of the enterprise's organizations.

*People who have yet to join.* Two engineers start next week and have not been invited. The add endpoint cannot take them, since it works by `user_id` for existing members. Their invites should list the new group's ID in `rbac_group_ids`, which assigns the group on acceptance. The inviting key needs `write:members`, plus `write:rbac_groups` because the list is non-empty. This route is closed to organizations that provision users automatically through JIT or SCIM.

*What the script does not restore.* A freshly created group has no roles, and the update endpoint changes only `name`, so these calls alone do not bring the permissions back.